An agricultural co-op is starting a crop advice chatbot on Claude Fable 5.2 (`claude-fable-5-2`), written in Java. The design notes assume that a declined question will be picked up by another model automatically.

That assumption holds only after opting in. On the Claude API, a refused request simply stops unless the caller has asked for refusal fallbacks, which name other models to use when a request is refused. For this reason, new `claude-fable-5-2` code should include the server-side `fallbacks` parameter by default.

The parameter is a beta feature. It goes on the beta messages call with the beta header `server-side-fallback-2026-07-01`. In the Claude Java SDK, the co-op's developer adds two calls to the beta `MessageCreateParams.builder()`:

```java
.fallbacksDefault()
.addBeta(AnthropicBeta.SERVER_SIDE_FALLBACK_2026_07_01)
```

The finished request is sent through `client.beta().messages()`.